Three user management operations in Claude Enterprise share one requirement. Moving an existing member to the `managed` role is the first, inviting someone with the `managed` role is the second, and attaching groups to an invite is the third. All of them call for a pair of scopes on the Enterprise Admin API key: the one that changes roles and creates invites, `write:members`, and the one that manages groups and their membership, `write:rbac_groups`.